A Zoom meeting UUID with `/` or `//` in it needs extra handling when it becomes part of the path for Zoom's recordings API. The Recording & Transcription guide in the partner-built Zoom plugin for Claude handles the case before building its request:

```javascript
const encodedUuid = encodeURIComponent(encodeURIComponent(meetingUuid));

const response = await axios.get(
  `https://api.zoom.us/v2/meetings/${encodedUuid}/recordings`,
  {
    headers: { 'Authorization': `Bearer ${accessToken}` }
  }
);
```

Nesting one `encodeURIComponent` call inside another is how the example meets the guide's rule that such a UUID must be double-encoded.